**`/web-setup` says I'm not signed in, but I logged in before**

*Claude Code answers with "Not signed in to Claude. Run /login first." I definitely signed in at some point. What gives?*

That response means the Claude Code CLI has no valid claude.ai sign-in right now, and an earlier sign-in that has since expired produces the same message. Sign in again and retry, both at the Claude Code prompt:

```text
/login
```

Use your claude.ai account for the sign-in; authenticating with an API key doesn't count. Then rerun the command that connects GitHub for cloud sessions:

```text
/web-setup
```

On Team and Enterprise plans, `/web-setup` is available only after an Owner turns on Quick setup.